"Voice Constant, Tone Flexes" is a reference file of the brand-voice-enforcement skill in Brand Voice, Tribe AI's plugin for Claude Cowork. It treats voice as the brand's fixed personality and tone as the way the brand speaks in a given context. The file lists four common enforcement mistakes: applying all voice attributes at maximum intensity, confusing voice with tone, rigid enforcement over natural flow, and ignoring the audience.